`archil/` and `openshell/` are variants of the `self-hosted-sandboxes/` quickstart for Claude Managed Agents that replace its Docker containers. In `archil/`, Archil persistent sandboxes all mount one SEC EDGAR disk, so parallel analyst sessions work on 70 GB of filings in place. The all-CLI `openshell/` uses NVIDIA OpenShell sandboxes, each confined by a `policy.yaml` to a filesystem allowlist and six routes on `api.anthropic.com`. It keeps the environment key on the host by piping the per-session token over stdin to this command:

```
ant beta:worker run
```